An auction house catalogs one estate at a time. For each estate, its backend launches a fresh container in which an agent turns inventory notes and photos into lot descriptions. The first prototype rebuilt the container image for every estate just to bake the notes in.

Self-hosted Claude Managed Agents has a simpler pattern for a container that you start for each session. No API serves the working directory where the agent keeps its files, so a mount does the job:

1. Stage the session's files, here one estate's notes and photos, in a directory.
2. Mount that directory as the container's working directory.
3. Collect the resulting files after the container exits.

The backend therefore waits for the exit before it gathers the lot descriptions. This pattern is specific to per-session containers that you start; Kubernetes and Docker Compose deployments use Git repositories, uploads or the Files API.